`platform_google_managed_project_data_controls_updated` is an activity type in the Claude Compliance API feed at `GET /v1/compliance/activities`. Its object, `PlatformGoogleManagedProjectDataControlsUpdated`, records that the Google-managed data controls of a Google Cloud project were updated. The string field `gcp_project_number` gives the number of the Google Cloud project whose controls changed. The optional `updates` field is an array of objects that lists the changes applied in that update.